**Q: Which parts of an agent can I blank out for a single Claude Managed Agents session, and which ones refuse?**

In an `agent_with_overrides` object, which changes agent settings for one session, `null` clears a field, and `[]` also clears a list field. The five fields fall into three groups.

`system` and `skills` can always be cleared.

`model` can never be cleared: `model: null` fails with a 400 error, `agent_model_required`.

`tools` and `mcp_servers` can be cleared under conditions. Clearing `tools` returns 400 when the session's effective `skills` is non-empty, since skills require the `read` tool. Clearing `mcp_servers` returns 400 when the effective `tools` still contains an `mcp_toolset` that references one of the agent's servers, so drop those entries with a `tools` override in the same request.